Nothing happened on disk. A developer at a car-rental firm asked Claude to rename a batch of fleet reports, got a reply naming a shell command, and found every file untouched. That outcome is expected with the Claude API's bash tool (`bash_20250124`), because it is a client tool, meaning the execution happens on the developer's side. Claude asks for a command in a `tool_use` block and never runs it.

The missing piece is in the rental firm's application. It has to own a bash session in its own environment, run the requested command there, and return the output to Claude in a `tool_result` block. Claude decides which command to request, while the shell process, the timeout and the safety checks all belong to the application. Until that code exists, requested commands have no effect.